**Q: How does `/process-doc` capture the odd cases, and is there anywhere to track whether the process is working?**

Both have their own table in the standard operating procedure (SOP) template of the `/process-doc` skill in Anthropic's Operations plugin. Exceptions and Edge Cases is a two-column table that pairs each scenario with what to do about it. Metrics has three columns, recording the metric, its target and how to measure it:

```markdown
### Exceptions and Edge Cases
| Scenario | What to Do |
|---|---|
| [Exception] | [How to handle it] |

### Metrics
| Metric | Target | How to Measure |
|---|---|---|
| [Metric] | [Target] | [Method] |
```

These two tables come after the Detailed Steps section and before Related Documents.